**`legal-builder-hub`: finding and vetting community skills**

`legal-builder-hub` is the Claude for Legal plugin from Anthropic that finds and vets community legal skills. Its commands for this are:

- `/legal-builder-hub:registry-browser` searches watched registries for community legal skills.
- `/legal-builder-hub:skill-installer` installs a community skill with trust checks.
- `/legal-builder-hub:skills-qa` evaluates a skill against the Design Framework.
- `/legal-builder-hub:related-skills-surfacer` suggests community skills from activity in other plugins.

Running `/legal-builder-hub:cold-start-interview` produces a practice profile interview and a starter-pack recommendation.